Copy-pasting, custom scripts and manual data wrangling are the three chores that one Claude marketplace listing says its users can skip. In their place, the user puts a natural-language question to the assistant, and the reply is grounded in data taken directly from the Gemini digital-asset exchange's APIs. This claim comes from the claude.com listing for the Gemini MCP plugin.